**Q: The commits from my Claude Code background session are already on my default branch locally. Will deleting the session still get blocked for "unpushed" commits?**

Not on Claude Code v2.1.248 or later, provided two conditions hold. That release let deleting a background session succeed when the worktree's commits are already on the local copy of your `origin` remote's default branch, and your main checkout has that branch checked out.

Before v2.1.248, the same delete was refused with `has commits that are not pushed anywhere`, even though the commits were on that branch. Background sessions are the conversations listed in agent view, the research-preview screen you open with `claude agents`.